A product manager asks for a new call-reporting dashboard, and the quickest route seems to be extending the old code that reads call records. Kwame, the engineer, wants to know whether that foundation is acceptable. The migration posture step of the Zoom Phone preflight runbook, from the partner-built Zoom plugin in Anthropic's knowledge-work-plugins repository, rules it out: "Do not build new features on legacy v1 call logs."

That step has two further checks. Webhook consumers, the code that receives Zoom Phone events, should be ready for `call_element` event names and fields. A field-mapping adapter should also exist for old and new payload shapes, so that data in either shape can be handled. Kwame keeps the dashboard off the v1 call logs, confirms that his consumers recognize `call_element` names and fields, and checks that the adapter is in place.